**Full parameter list for the Sign in with Claude authorization URL?**

*Python. What goes in the query string, and how do I generate the random bits?*

For Sign in with Claude (beta), the query has eight parameters: `response_type=code`, `client_id`, `redirect_uri`, `scope`, `state`, `nonce`, `code_challenge` and `code_challenge_method=S256`. Anthropic's Python example generates `state` and `nonce` with `secrets.token_urlsafe(32)` and the PKCE code verifier with `secrets.token_urlsafe(64)`. The challenge is the verifier's hash, from `authlib`'s `create_s256_code_challenge`. Store `state`, `nonce` and the verifier in the user's session.

```python
import secrets
from urllib.parse import urlencode
from authlib.oauth2.rfc7636 import create_s256_code_challenge

state = secrets.token_urlsafe(32)
nonce = secrets.token_urlsafe(32)
code_verifier = secrets.token_urlsafe(64)

query = urlencode({
    "response_type": "code",
    "client_id": "clid_01ABcDeFgHiJkLmNoPqRsTuV",
    "redirect_uri": "https://app.example.com/claude/callback",
    "scope": "openid email",
    "state": state,
    "nonce": nonce,
    "code_challenge": create_s256_code_challenge(code_verifier),
    "code_challenge_method": "S256",
})
authorize_url = f"https://auth.claude.com/oauth/authorize?{query}"
```